**`status.last_checked_at` as the clock for rechecking a repair**

`status.last_checked_at` tells you when to look again at a customer-owned storage bucket that you have fixed. Get the bucket through the Claude Admin API (header `anthropic-beta: efs-2026-10-01`) about a day after that time. If `status.healthy` remains `false`, go through the fix again and recheck. An earlier look usually shows `false` anyway, until the next check passes. Don't hold out for the beta organization webhook event `external_storage.recovered`, because it might not arrive.